**Rate limits on the server, cache headers on the client**

A Model Context Protocol (MCP) client that fetches a remote server's public discovery metadata over HTTP SHOULD honor the cache headers it receives. The server, for its part, SHOULD apply rate limits to its discovery endpoints. The two measures together address denial of service for MCP Server Cards, the format of that metadata. They are listed among the security implications of SEP-2127 (created 2026-01-21), a Final proposal preserved as a record of the accepted design.